**Q: One of our MCP connectors just isn't showing up in the Claude Office add-in, and there's no error anywhere. Where should I start looking?**

Start with that connector's templates. An `mcp_servers` entry can use `{{key}}` placeholders in its `url` and `headers` values, which the add-in fills from the manifest params, extension attrs and bootstrap response. When a placeholder has no value, the add-in skips that connector without showing an error.

A key can lack a value because of a typo or because it was never set anywhere. The claude-for-msft-365-install bootstrap guide therefore advises checking templates first when a connector is missing. Compare each `{{key}}` with the keys you actually set.